# Draft policy: review queues keyed to plugin `reach`

**Scope.** This sample policy routes plugin versions to reviewers using the `reach` value from the Plugins API for Claude Enterprise. The queues are this team's choice, while the meaning of each value comes from the API.

**Queue A: `remote`.** The version declares an MCP server, a CLI, or something counted as one. This value takes precedence over everything else that the version declares.

**Queue B: `privileged`.** The version is not `remote`, and it meets at least one privileged condition or the server could not rule one out. Reviewers start with these examples of such conditions:

- `monitors/monitors.json`, which counts as a monitor, a background command that stays running during a session
- `.lsp.json` at the plugin's root, which counts as a Language Server Protocol (LSP) server
- any file in a root `workflows/` folder, which counts as a workflow, a script that Claude Code can run
- shell-command syntax below the frontmatter of a skill or command

For the last item, reviewers also look for text that an argument or a plugin option can turn into a shell command, since that counts equally. Claude Code can execute the command before the text is sent to Claude, and it does so where the member's session runs, which may be the member's own computer.

**Queue C: `contained`.** The version falls in neither category above. Typically it holds just skills, commands, and agents, with no file that meets a privileged condition.

**Queue D: `null`.** The version is unclassified and never enters Queue C by default. One cause is storage before components were recorded.

**Age rule.** Reviewers inspect the files of older versions whatever the label says. The server normally assigns `reach` at storage time under the rules of that moment, so an old value can be lower than the version's actual reach.